**Requirements review: an administration tool for Claude Platform on AWS**

A team submitted seven requirements for a tool that manages its organization through the Admin API on Claude Platform on AWS. Each one is marked below.

1. *Create and manage workspaces.* **Feasible.** Workspace endpoints are among the four groups supported, alongside CMEK external keys, telemetry destinations, and usage and cost analytics.
2. *Authenticate with an `org:admin` OAuth token.* **Rejected.** Neither OAuth tokens nor Admin API keys work on this platform. Requests go through Amazon's gateway, signed with the user's AWS credentials.
3. *Register a customer-managed encryption key (CMEK) and attach it.* **Feasible.** Use the external-key endpoints, or do the same steps in the Claude Console.
4. *Validate the key in a separate step before attaching it.* **Rewrite.** No validate endpoint exists here. Validation takes place when the key is attached to a workspace, so the tool should report the result of that step. On Claude Models on Google Cloud (Anthropic managed), by comparison, keys are registered, verified and attached in the Claude Console.
5. *Invite staff and edit workspace membership.* **Rejected.** The endpoints for members, workspace members and invites are unavailable.
6. *List API keys and fetch rate-limit reports.* **Rejected.** Both are missing on this platform.
7. *Pull spend from `GET /v1/organizations/cost_report`.* **Rewrite.** The legacy cost and usage reports are both absent. Use the beta `GET /v1/organizations/analytics/cost` and `GET /v1/organizations/analytics/usage`, authorized by the IAM actions `ListAccountCost` and `ListAccountUsage`. Each request covers only the workspaces in its endpoint's region.